Aisha's agent, built in Python on the Claude Agent SDK, prepares software releases. Two things bother her. She wants her own logging code to fire at certain moments while the agent works, and so far she has been wrapping the entire run and guessing at what happened inside. She also has one agent juggling test review and release notes together, when each deserves focused attention.

The Agent SDK has a capability for each problem. Hooks run custom code at key points in the agent lifecycle, which gives her logging code a proper place to execute. Subagents are specialized agents that get spawned for focused subtasks, so the test review can go to one subagent and the release notes to another. Both are Claude Code capabilities available through the SDK, in TypeScript as well as Python.